A real estate app turns listing data into slide decks for agents. The team sends some requests to `claude-haiku-5-5` and others to `claude-opus-5-6`, and a developer has started a lookup table to track which model can use the deck-building capability.

The table is unnecessary. The capability is the pre-built PowerPoint Skill (`pptx`), one of Anthropic's Agent Skills, which package instructions, metadata and optional resources that Claude uses when relevant. Agent Skills are available on every Claude model, so both routes can use them. In the Messages API, each request lists the Skill's `type` and `skill_id` in `container.skills` and includes the code execution tool. The thing worth checking is the platform: on Microsoft Foundry, for instance, Skills work only on Hosted on Anthropic deployments.